An internal prototype at a co-working space lets an agent unlock meeting rooms, and some requests just sit there unanswered. The Python developer set the tool's `permission_policy` to `auto` and assumed the SDK helper would settle everything. The Claude Managed Agents session tool runner executes custom tools, the functions your application hosts, but it makes no approval decisions. `auto` can return `ask` for a call, just as `always_ask` does. The developer's own event loop must allow or deny each such call by sending a `user.tool_confirmation`.

Who can send that event also matters. The runner acts on a call's first confirmation, whoever sent it. An agent that can reach the project's API credentials can therefore approve its own unlock request, so those credentials must stay out of the agent's reach.